**Q: I just finished classifying my first system with the ai-governance-legal plugin and now have a role and a tier. What does `/ai-inventory` suggest I do after that?**

Step 3 of the classification walk-through, called Recommendations, tells Claude to offer three next steps. The first is a walk through the system's EU AI Act obligations, offered in these words: "Want me to walk through obligations for this system? I'll do it in conversation — I don't derive them from a table." The second is running `/ai-governance-legal:aia-generation`, which produces a full impact assessment. The third is setting a next review date, which gets added to the inventory.